Reviewing a draft protocol, a quality assurance auditor wants to see which parts of the international good practice guideline support its rules on departures from the study plan.

The example text in section 10.1.10, "Protocol Deviations," of the template in Anthropic's clinical-trial-protocol skill (FDA-Clinical-Protocol-Template.md, anthropics/healthcare repository) says its practices are consistent with International Conference on Harmonisation Good Clinical Practice (ICH GCP) and cites three parts:

- 4.5 Compliance with Protocol, sections 4.5.1, 4.5.2 and 4.5.3
- 5.1 Quality Assurance and Quality Control, section 5.1.1
- 5.20 Noncompliance, sections 5.20.1 and 5.20.2

The practices these citations accompany include treating any noncompliance with the protocol, ICH GCP or the Manual of Procedures as a deviation and having the site develop and promptly implement corrective actions. The text is a guide to customize, so the auditor can compare the draft's citations against this list.